Full setup in the `cold-start-interview` skill of Anthropic's ai-governance-legal plugin (claude-for-legal repository) is offered as a 15-minute option. Beyond what the 2-minute quick setup captures, it adds the user's use-case registry and red lines, governance tiers, vendor AI playbook positions and escalation matrix. Two further items are drawn from documents: a house-style template for AI impact assessments (AIAs), extracted from a seed assessment, and AI policy commitments, extracted from the user's actual policy.